**Which way an MCP client should obtain its client ID**

An MCP client that already holds credentials for an authorization server should use them first; that approach is pre-registration. When the client and server have never dealt with each other, as happens most often, the fitting approach is a Client ID Metadata Document, a JSON file hosted at the HTTPS URL that serves as the client ID. A Model Context Protocol client supporting both tries pre-registration before the metadata document. With neither on offer, it should prompt the user for a registered client's ID, plus its secret when one exists.